**Q: Our logs show `cmek_not_ruled_out` from a call that adds a credential to a Claude Tag Bundle. Is that a real code for this endpoint, and is it a permissions 403?**

It is a real code, but its status is 400, not 403. The Create Bundle Credential endpoint of the beta Claude Tag API, `POST /v1/organizations/claude_tag/bundles/{bundle_id}/credentials`, stores a secret on a Bundle so that Claude Tag can add it to sessions' requests. Among the codes it can return are two that start with `cmek_`: `cmek_not_ruled_out` and `cmek_operation_unsupported`. Both come with HTTP status 400, and both appear as the value of `error.details.error_code` in the response body. If your handler switches on that field, list the two alongside the endpoint's other 400 codes, such as `bundle_on_call` and `credential_limit_exceeded`.